Building an internal admin form for a university lab, Mei wants a colleague to pick a workspace, pick an automated account and choose its level of access. She needs to know where each of those three values goes in the request.

The Claude API's beta Create Service Account Workspace Member endpoint splits them between the URL and the body. The target workspace's ID fills the `workspace_id` path parameter in `POST /v1/organizations/workspaces/{workspace_id}/service_accounts`. The JSON body has two parameters: `service_account_id`, the tagged ID of the service account to add, and `workspace_role`, the role to assign in that workspace.

```json
{
  "service_account_id": "svac_01SDCCSbTxrXDpWc1phhtcfK",
  "workspace_role": "workspace_developer"
}
```

Her backend must authenticate with an OAuth access token that has the `org:admin` scope, because Admin API keys are not accepted here.